**Decision guide: connector or skill in Claude Science**

Claude Science, Anthropic's research app, reaches information through connectors and through scientific data skills. Anthropic's product guide bases the choice on where the answer lives.

**Does the answer live in the organization's own systems, with entitlements that matter?** Use a connector. Examples of such systems are an ELN, a CTMS and a regulatory document repository. Claude Science is MCP-native, so any MCP server connects, including data warehouses, ELNs, ticketing and internal services. The guide lists connectors in two groups:

- Scientific databases: Basecamp Research, Phylo, protocols.io, ToolUniverse, Open Targets, Wiley, Clarivate, Owkin
- Lab and partner tools: Benchling, Modal, SandboxAQ, Revvity Signals, Boltz, Inductive Bio, Latch Bio, Synthesize Bio, Helix, 10x Genomics, Medidata, BioRender

**Does the answer live in the public record?** Use a skill when the value lies in querying that record precisely, reproducibly and in combination with other sources. A question about CPIC dosing guidelines, allele function or a gene–drug interaction suits `clinpgx-database`, which queries ClinPGx (PharmGKB). A question about recalls, drug labels, adverse event reports, UNII identifiers or device 510(k)/PMA records suits `fda-database`, which searches openFDA.

**Does it need both?** According to Anthropic, most real questions do. Claude pulls the internal context through a connector, grounds it against public reference data through a skill, and returns an analysis that the scientist can verify line by line.

**Does nothing in the catalog fit?** Anthropic describes the catalog as "opinionated but open". An internal API can be wrapped once, after which every future session inherits it. Any working pipeline can be saved as a reusable skill, and a custom specialist for the lab's own methods can be built from inside any session.